Separate organizations are required of a company offering Enterprise Frontier Safeguards (EFS) on Claude Platform: one for its customers' traffic, another for its own internal use of Claude. Dividing a single organization into workspaces doesn't meet the requirement. The setup steps on the **Enterprise Frontier Safeguards** card in the Verification Portal (portal.anthropic.com) can create the internal organization or link an existing one. Once that link is made, it can't be undone.